Four top-level fields, `id`, `object`, `created` and `model`, carry the status "fully supported" in responses from the OpenAI SDK compatibility layer. That layer is Anthropic's way to test the Claude API from an official OpenAI SDK. It is meant mainly for testing and comparing model capabilities rather than for long-term production use in most cases. In Python, the fields sit directly on the response object:

```python
import os

from openai import OpenAI

client = OpenAI(
    api_key=os.environ.get("ANTHROPIC_API_KEY"),
    base_url="https://api.anthropic.com/v1/",
)

response = client.chat.completions.create(
    model="claude-opus-5-6",
    messages=[{"role": "user", "content": "Say hello."}],
)

print(response.id, response.object, response.created, response.model)
```